**I'm new to this skill and trying to picture the last part. When the clinical-trial-protocol skill reaches its concatenation step, what actually happens, in order?**

The concatenation subskill, Step 5 of the clinical-trial-protocol skill in Anthropic's anthropics/healthcare repository, moves through five stages. First it verifies prerequisites, confirming that Step 4 is marked completed and that the three section files exist. Second, it concatenates those section files into `waypoints/protocol_complete.md`. Third, it verifies the complete protocol by reading the new file and checking that all 12 section headers are there. Fourth, it updates the metadata in `waypoints/02_protocol_metadata.json` and `waypoints/intervention_metadata.json` to mark the protocol complete. Fifth, it displays a completion summary with protocol details, file statistics, disclaimers and next steps.